**Q: A colleague told me every Claude API call now needs a workspace header. My code has never sent one. Am I doing something wrong?**

A: That depends on the scope of your Developer API key, and your colleague's rule covers only one case. When a key is scoped to one workspace, it works only there, and Claude API requests may omit the `anthropic-workspace-id` header entirely. Sending it is allowed, but the value must be the ID of the key's own workspace. Naming some other workspace puts the request outside the key's reach, and the API answers with a 404 `not_found_error`.

The header is mandatory on Claude API requests made with a key scoped to the organization, which is likely the kind of key your colleague uses.